Court dockets are monitored for filings and deadlines in Claude for Legal by a scheduled agent named docket-watcher, which ships with the litigation-legal plugin. Risk, landscape and the house style for briefs are the subjects of that plugin's cold-start interview, run as `/litigation-legal:cold-start-interview`. Anthropic publishes both in anthropics/claude-for-legal, where plugins are meant to speed up a lawyer's review without replacing it.